**I've got an exam coming up and only short gaps between classes to study. If I make flashcards with the Quizlet plugin for Claude, I have to jump over to Quizlet to actually look at them, right?**

No, you can review them within Claude. The Quizlet listing in the Claude marketplace names both of your situations, cramming for an exam and doing a quick review between classes, and says the plugin instantly generates flashcards for review inside Claude. Going to Quizlet is the second option. You can open the full flashcard set in Quizlet when you want its different study modes.